A support specialist at a small software company keeps getting bug reports like "the checkout page is broken," with nothing about what the person clicked or saw. She uses Claude in her daily work and wants a way to capture a problem on screen along with the details around it.

Jam, a listing in the Claude Marketplace, is aimed at this need. Its stated purpose is to "Record screen and collect automatic context for issues," which pairs a screen recording with context that is gathered automatically rather than written up by hand.

To get it, she goes to claude.com/marketplace/plugins/jam and selects the "Add to Claude" button, which opens in a new tab.